`after_any_change` is the procedure from the `install` command of `plant_setup.py` that Claude for Manufacturing skills follow to save the plant profile or rates, after writing the files at `profile_path` and `rates_path`. A first save has its own sequence: `render` each file (with `--kind rates` for the rates file), read the page itself before publishing if it already exists, publish with the `file_path` and `files` printed, read the file back, and give the line from `saved` word for word. The answer "yes, folder only" skips the pages. In Cowork the files then last only for that task, and the skill must say so.